**Q: CAISey's answers can carry lines like "not advice" as well as notes like "estimated". Which of those does the Claude for Financial Advisors plugin pass along?**

It passes along the second kind only. The CAISey rules in Anthropic's Claude for Financial Advisors plugin separate two sorts of text in an answer from CAISey, CAIS's assistant. A line about how the information may be used, such as that it is for the advisor's evaluation or is not advice, is not a field and goes nowhere in what the read returns. A figure's own qualifiers stay with the figure. If CAISey says a total is an estimate, or gives a value's as-of date, Claude is told to keep that with the number it describes.